`"continue_unthreaded"` tells the Anthropic SDK thread helper what to do if the Claude Messages API refuses message threads, a beta that stores a conversation briefly on the server. Refusal happens, for example, for an organization with HIPAA readiness enabled. With this value, the helper sends without the `thread` field. It is set when the helper is created, through `unsupported_request_behavior` in Python or `unsupportedRequestBehavior` in TypeScript.

```python
import anthropic

client = anthropic.Anthropic()
thread = client.beta.messages.thread(
    model="claude-opus-5-6",
    max_tokens=16000,
    unsupported_request_behavior="continue_unthreaded",
)
```